Each auction at an online antiques marketplace lasts two weeks, and Claude answers bidders' questions from an uploaded lot catalog. A scheduled cleanup script is supposed to remove old catalogs, but it silently stopped running months ago.

The Files API on the Claude API can retire them unaided. Adding the `expires_in_seconds` form field to the `POST /v1/files` upload makes a file expire automatically. It takes an integer between 3,600 (1 hour) and 7,776,000 (90 days); fourteen days is 1,209,600. The value can't be changed afterward. A file uploaded without the field persists until `DELETE /v1/files/{file_id}` is called, which is why the old catalogs accumulated.

Expiration is a lifecycle feature and not a guaranteed-deletion control. After `expires_at` the content is no longer retrievable through the API, but it may be retained for a limited period for safety review before permanent deletion.